Imani sells handmade ceramics and has a vivid picture of the market overview she wants, yet her prompt reads only "tell me about pottery sales." The reply misses her picture entirely, because the model never saw it. The skill she needs is what Claude Academy's AI Fluency for Small Businesses course calls Description: communicating the vision so the model can act on it. The course's shorthand is to tell the AI what good looks like. In practice, that means clear, specific, well-structured prompting that translates a creative vision into terms the model can act on. Imani would rewrite her request to spell out what a good overview contains for her studio, state each point specifically, and organize the prompt so its parts are easy to follow.